**One agent session went off the rails. Can I isolate only the memory changes from that run?**

Filter the version list by `session_id`. Claude Managed Agents memory stores (public beta) record an immutable version for each change to a memory, and the list call accepts several filters: `memory_id` for a single memory, `operation` for one kind of change (`"created"`, `"modified"` or `"deleted"`), `session_id` for one session, `api_key_id` for one API key, and `created_at_gte` / `created_at_lte` for a time range. Using the Python SDK, with `store` as your memory store and `session_id` holding the session's ID:

```python
for v in client.beta.memory_stores.memory_versions.list(store.id, session_id=session_id):
    print(f"{v.id}: {v.operation}")
```

When the suspect is a backend integration and not a session, `api_key_id` is the filter to use.